**New to this: when I stream a Claude response with thinking, which events carry the thinking part?**

Watch for two names: `thinking_delta` and `signature_delta`. Those are the events that stream Claude's thinking output in the Messages API. Regular answer text arrives as `text_delta`, so a handler that only reads text deltas isn't handling the thinking ones.

A streamed message can contain several content blocks, including `text`, `tool_use` and `thinking`. If the stream is interrupted during a thinking block, that block cannot be partially recovered. You can resume streaming from the most recent text block.